Mike Teso owns Liberty Trailers, a three-plant trailer manufacturer in Indiana. According to Lina Ochman's September 10, 2026 article on Anthropic's Claude SMB Tour, he built a reconciliation tool for a newly acquired factory in about 15 minutes. His IT director, who had spent years saying he did not need AI, replaced paper production schedules with live dashboards in days rather than months.